A university IT developer wrote a nightly script that treats any security control absent from the results as fine. One night a control that had been failing vanished from the output, and the report turned green. The script reads the Compliance API's Security posture results endpoint, `GET /v1/compliance/organizations/{organization_id}/security_posture`, which leaves some controls out and does not name the ones it omits. A missing control must never be counted as Passed.

Saving the `id` values from the organization's earlier responses catches a control that was once listed and is now gone. In Python, with two parsed responses:

```python
earlier_ids = {c["id"] for c in earlier["controls"]}
current_ids = {c["id"] for c in current["controls"]}
now_omitted = earlier_ids - current_ids
```

The comparison has a blind spot: a control that no response has ever listed appears in neither set, so it cannot be found this way.